**Questions about multi-turn tool use on the Claude API**

In a tool conversation, Claude asks for a tool with a `tool_use` block and the application answers with a `tool_result` block. The answers below concern how one request relates to the next.

*Why does Claude run my tools one at a time?*
The format of the message history is the likely cause. When there are several results, place all the `tool_result` blocks in a single user message. Avoid sending one per turn.

*I set `disable_parallel_tool_use` and nothing changed. Why?*
It was probably set too late. The setting belongs on the request whose response contains `tool_use`, and adding it afterward leaves earlier tool calls untouched.

*What triggers `tool_use ids were found without tool_result blocks immediately after`?*
There are two causes. Some `tool_use` IDs may have no result, or the user message may open with something other than a `tool_result`. If an assistant response has three `tool_use` blocks, the reply needs three `tool_result` blocks, with any text coming after them.

*Can text always follow the results?*
No. If a server tool is waiting, meaning its `server_tool_use` or `mcp_tool_use` block lacks a result, and the prior `stop_reason` was `tool_use`, trailing content causes `was found without a corresponding ... block`. Send the client results alone.

*Why does prompt caching miss on every turn?*
Compare `tool_choice`, `output_config.effort` and the thinking configuration across requests. Hold effort and thinking steady throughout the cached conversation. Either keep `tool_choice` the same or set the `cache_control` breakpoint before the spot where requests differ.